Claude Sonnet 3.7 cut the time Solvely needed to generate its real-time interactive visualizations from minutes to seconds, according to Anthropic's case study of the education company. Solvely had built the visualization feature using Claude's coding abilities, which it discovered as its platform evolved. The case study attributes the speedup to the improved performance of Claude Sonnet 3.7 and calls it critical for maintaining engagement with Solvely's young user base.